Workflows that cross several services need a Claude skill that divides the work into clearly separated phases, passes data from one service's MCP connection to the next, validates each phase before starting the following one, and handles errors in a central place. Anthropic groups these techniques under the second pattern of "The Complete Guide to Building Skills for Claude", which it calls multi-MCP coordination.